The logs of cloudflared, Cloudflare's tunnel agent, are the place to look when a tunnel in MCP Tunnels (private beta) does not connect. Common causes are an invalid tunnel token and a firewall blocking outbound port 7844 TCP/UDP to Cloudflare's edge. Verify outbound connectivity to the ranges 198.41.192.0/19 and 2606:4700:a0::/44. The logs may also show `failed to sufficiently increase receive buffer size`, which is a QUIC transport tuning issue. The quic-go UDP buffer documentation explains how to adjust it.